An exception to one data handling status does not carry over to the other in Claude Managed Agents (beta, on the Claude API and Claude Platform on AWS). One ineligibility reaches all Managed Agents sub-features, and that one is HIPAA. The other leaves room for self-hosted Managed Agents under Legacy ZDR, and that one is zero data retention, abbreviated ZDR. Outside that self-hosted Legacy ZDR case, Managed Agents is ineligible for both.